**Q: I'm building a retrieval feature in Go with Claude. Since when does the SDK handle search result blocks, and can a tool result contain a document?**

The Anthropic Go SDK (anthropic-sdk-go) listed search result content blocks as a feature in two releases: version 1.5.0 on 2025-07-03 added support for them, and version 1.8.0 on 2025-08-08 listed them again.

Documents in tool results are supported too, though that came later. Version 1.11.0, released on 2025-09-05, added it. A project on 1.8.0 has both search result releases but predates documents in tool results, so choose 1.11.0 or later if your retrieval feature needs both capabilities.